A Bash command filter is a pattern in parentheses after `Bash` in the `allowed-tools` frontmatter field of a Claude Code slash command, and it limits which shell commands are allowed. `Bash(git:*)` permits only git commands, `Bash(npm:*)` only npm commands and `Bash(docker:*)` only docker commands. Filters can be narrower, down to a subcommand. The value `"*"` allows all tools, but the plugin-dev frontmatter reference marks it as not recommended.

```yaml
allowed-tools: Bash(git status:*), Bash(git diff:*)
```